A mobile developer has Claude Code hand part of a refactor to a subagent working in its own git worktree, a separate working folder of the same repository. The subagent reports that a git command was refused, and later Claude won't remove the worktree.

Both behaviors came with Claude Code 2.1.326. Subagents isolated in a worktree now refuse, in any repository, some git commands run in Bash that can rewrite branches shared with her checkout. The limit applies to those subagents; sessions are not affected.

The removal is blocked for another reason. The `ExitWorktree` tool refuses to remove a worktree while a background subagent or shell command may still be running in it. Claude can get past that refusal by passing `discard_changes`.